An IT administrator is setting up tools for a company's marketing department. She sees that the plugin they asked for arrives with certain vendors already configured, and some of them are not what the company pays for. She asks whether the team is stuck with those defaults.

It is not. The marketing plugin in Anthropic's GitHub repository anthropics/knowledge-work-plugins has a file named `.mcp.json` that pre-configures specific MCP servers, the connectors that link the plugin to outside tools. Those servers are the included choices, but any MCP server in the same category works. The reason is that the plugin describes its workflows by category instead of by product. In the knowledge base category, for instance, Notion is the included server, while Confluence and Guru are listed as other options. A department that keeps its documents in Confluence can use an MCP server for it in that category.